Natoma, a plugin in the Claude marketplace, ends its tool list with seven user and group tools:

- `Get_user`
- `find_users_by_attribute`
- `list_users`
- `get_user_last_location`
- `list_groups`
- `get_group`
- `list_group_users`

Each of these names uses underscores between words. The listing capitalizes `Get_user`, while the other six are entirely lowercase.